Graphite's Claude-based code review architecture breaks complex code analysis into discrete steps, each a specific task for Claude. The system also applies multiple validation layers, including voting, chain of reasoning and self-critique. Anthropic's Graphite case study says the purpose of these layers is to ensure that only high-quality comments reach developers.